An HTTP 400 response when adding a service account to a workspace through the Claude API can mean that the target workspace has been archived, since archived workspaces return that status. Archived service accounts are turned away too: they cannot join a workspace. Both rules belong to Create Service Account Workspace Member, the endpoint at `POST /v1/organizations/workspaces/{workspace_id}/service_accounts`.